**Q: I'm new to the Anthropic Terraform provider. I assumed that effort on a Bedrock agent is a plain string, like "high". Is that how it's written?**

No. In the `anthropic_beta_bedrock_agent` resource, which defines a Managed Agents agent on Amazon Bedrock, `model.effort` is an object, and the level is chosen by naming one of its nested attributes: `low`, `medium`, `high`, `xhigh` or `max`. These attributes have no fields of their own, so the chosen one is written as an empty object:

```terraform
model = {
  id     = "us.anthropic.claude-sonnet-5-5"
  effort = { high = {} }
}
```

The setting controls how hard Claude works on each inference call. It is optional, and when `effort` is omitted, the model's default level applies, if the model has one.